**`context-management-2025-06-27`: the beta header for clearing tool results**

`context-management-2025-06-27` is the Claude API beta header for context editing, the feature that clears old tool results from a conversation already in progress.

```
anthropic-beta: context-management-2025-06-27
```

Along with the header, the request sends `context_management` with an edit of type `clear_tool_uses_20250919`. Images inside the cleared tool results go too. On models with preserved thinking, this route keeps Claude's earlier thinking valid, whereas deleting or shortening those results in application code makes the thinking after them invalid.